**Getting an onboarding kit in front of the whole company**

An HR coordinator, Jun, has built a Claude plugin that bundles skills for drafting onboarding checklists. He wants it in the company's common collection and hopes colleagues will get it without having to look for it.

On Team and Enterprise plans, he publishes the plugin to his organization's library:

1. Navigate to Customize > Plugins.
2. Open the plugin.
3. Click "Publish to org."
4. If the organization requires review, choose how the plugin should be offered: Available to install, Installed by default, or Required. Add release notes for the reviewer if wanted, then submit.

Jun's organization requires review, so he picks Installed by default and writes a short release note on what the skills do. His choice is a proposal that the reviewer can change. The release notes are optional.